**`computer-use-2025-11-24` on Amazon Bedrock**

`computer-use-2025-11-24` is the beta value that goes with the earlier computer use tool, `computer_20251124`, on Amazon Bedrock, where Claude Fable 5.2 and Claude Mythos 5.2 continue to accept that tool. With the InvokeModel API, the value belongs in the `anthropic_beta` array of the request body:

```json
"anthropic_beta": ["computer-use-2025-11-24"]
```

Amazon Bedrock is the exception. On any other platform, Claude Fable 5.2 answers a `computer_20251124` entry with a 400 error.